Gwen Pillay has to tell her director which plugins earn their upkeep, broken down by department. Staff use both Claude Code and Cowork, and she would rather not build a telemetry pipeline just for a quarterly report.

Her organization is on the Enterprise plan, so the Analytics API fits. This endpoint returns install counts and invocation counts for each plugin, for each day, covering Claude Code and Cowork together:

```
GET /v1/organizations/analytics/plugins
```

The counts can be grouped by user or by RBAC group, which gives her the departmental view if the departments map to RBAC groups. One row needs explaining in her report: any plugin activity that arrives at Anthropic without a plugin name is collected into a single aggregate row labeled `third-party`, so it cannot be split out by plugin.